Sofia built a one-command helper for Claude Code, and now three teams want to use it with checks applied the same way for everyone. She is deciding whether a larger layout is justified. The plugin-structure skill in Anthropic's plugin-dev plugin (anthropics/claude-plugins-official) describes a standard plugin pattern that combines commands, agents, skills and hooks, illustrated by its `code-quality` example. The skill recommends the pattern for four cases: production plugins meant for distribution, team collaboration tools, plugins that require consistency enforcement, and complex workflows with multiple entry points. Sofia's project matches at least the second and third. To follow the example, she would keep the manifest at `.claude-plugin/plugin.json` and arrange components in `commands/`, `agents/`, `skills/` and `hooks/`, with helper scripts in `scripts/`. Enforcement would come from hooks, which apply standards automatically.